# Decision guide: which context lifecycle lever fits a Claude agent?

Three techniques shrink the history that an agent on the Claude API carries. *Context editing* clears stale tool results. *Automatic compaction* uses a threshold to stop a long loop from carrying everything forward. A *prune* is your own code rewriting old tool results.

**First question: is the session long?** These levers pay only on sessions long enough to need them. Anthropic tested them with an issue-triage agent on an earlier Claude model that had no preserved thinking. Its prune ran at each task boundary and swapped every search result of over 2,000 characters for a one-line extract.

| Lever | 20-issue run | Run with 2.6 times the tokens |
| --- | --- | --- |
| Context editing | Added 73% to cost | No change |
| Compaction | Little or no saving | Saved 32% |
| Prune | Little or no saving | Saved 39% |

A short session has little to gain from any of the three.

**Second question: does the model have preserved thinking?** On such models, thinking blocks become invalid when your application edits a turn that comes before them, and the request can then get a 400 error. Claude Haiku 5.5, Claude Sonnet 5.5, Claude Opus 5.5 and Claude Fable 5.2 are in this group.

- *With preserved thinking:* rule out the prune and choose server-side compaction. Neither it nor server-side context editing counts as rewriting a tool result.
- *Without preserved thinking:* the long-run results above support either the prune or compaction.

**Third question: are you using context editing anyway?** Every clear costs a cache write, so clear in a few large batches and avoid many small ones.